**Resume** is the control that ends a pause on a Claude Managed Agents agent flagged by risk detection, and it is confirmed with **Resume agent**. It belongs at the end of the procedure, once the fix has been applied and the agent's existing sessions have been updated. After it, new sessions are allowed to start again. The sandboxes that the pause ended are not recovered.